An astronomy club's observing-guide builder has a hand-written TypeScript loop around the Claude API, plus a tiny client that reads the raw event stream directly. Neither uses a tool-runner helper, and both pass streamed tool input straight to a database.

Their tools set `eager_input_streaming: true`, so the API sends input unvalidated and the checking falls to the developer. In the TypeScript loop, the `tool_use` block's input goes through the schema first:

```ts
const result = schema.safeParse(block.input);
```

A Python loop would use a pydantic model or explicit type checks. In either language, a schema failure is handled exactly like invalid JSON: the tool does not run.

The raw SSE client, like any cURL-based one, takes two steps. It applies a strict `JSON.parse` to the accumulated `input_json_delta` fragments, and then validates the parsed object against the tool's schema.